`onAICompanionFeatureTurnOffByParticipant` is a callback in the Zoom Meeting SDK for Windows that fires when a participant turned off an AI feature before the host joined. Its argument is an `IAICompanionFeatureTurnOnAgainHandler*`. As the partner-built Zoom plugin in Anthropic's knowledge-work-plugins repository shows, the handler exposes two lists of type `IList<AICompanionFeature>*` and gives the host two choices: `TurnOnAgain()` turns the features back on, and `AgreeTurnOff()` keeps them off.

```cpp
void onAICompanionFeatureTurnOffByParticipant(
    IAICompanionFeatureTurnOnAgainHandler* handler) override 
{
    if (handler) {
        IList<AICompanionFeature>* features = handler->GetFeatureList();
        IList<AICompanionFeature>* deletedAssets = 
            handler->GetAssetsDeletedFeatureList();
        
        handler->TurnOnAgain();
        // handler->AgreeTurnOff();
    }
}
```